**`provider.signed_principal`: the ARN that AWS signs**

`provider.signed_principal` is a field of the `federated_actor` that the Safety Cases API (beta) records as the sender of a flagged message on Claude Platform on AWS. Its value is the ARN of the IAM principal, and AWS signs it. The same actor has `subject`, the caller's identifier. Read `subject` with care when it is a role session's ARN, since the session name might have been chosen by the caller.